# Retrospective: a badly timed gap during a Helm MCP tunnel ID fix

**Background.** An engineer corrected `tunnel.id` in `values.yaml` for a Claude Enterprise MCP tunnel named `mcp-tunnel`, installed with Helm and not managed by Argo CD. The setup component had issued the server certificate, so the fix required removing the stored domain and running setup, although the domain itself was correct. (On a research preview tunnel, this procedure requires release 3.0.0 or later.)

**What happened.** The engineer began with the removal:

```bash
kubectl -n mcp-tunnel patch secret mcp-tunnel -p '{"data":{"tunnel-domain":null}}'
```

Only afterward did they search for the recorded chart version and digest. New pods can't start between that patch and a passing setup run, so the search prolonged the risky period.

**Better order.** Fill in the upgrade command first and leave it unexecuted, with `--set setup.force=true` after `-f values.yaml`:

```bash
helm upgrade mcp-tunnel \
  oci://us-docker.pkg.dev/anthropic-public-registry/charts/tunnel:<chart-version>@<chart-digest> \
  -n mcp-tunnel \
  -f values.yaml --set setup.force=true &&
  kubectl -n mcp-tunnel rollout status deployment/mcp-tunnel &&
  kubectl -n mcp-tunnel get pods -l app.kubernetes.io/component=gateway
```

Patch the Secret, then run this command immediately. A setup failure calls for correcting the error and repeating the command. Setup needs a valid setup token only when you obtained one for the correct tunnel.

**A second gap.** The engineer treated a passing setup as the end of the work, but the upgrade doesn't always replace the pods. After setup passes, wait for any rollout to end and for this listing to show no `Terminating` pod:

```bash
kubectl -n mcp-tunnel get pods -l app.kubernetes.io/component=gateway
```

Then restart the deployment:

```bash
kubectl -n mcp-tunnel rollout restart deployment/mcp-tunnel
```